"I'm working from home today. How do I access internal resources?" reads like a message from an employee, but in Anthropic's IT support example Claude wrote it. It was the second of two simulated questions, and each of the two was answered from a different knowledge base entry. What prompted this dry run was a self-test line placed after the entries and the response format: "Write some test questions for yourself and answer them using the knowledge base, just to make sure you understand how to use the knowledge base properly."